**Compliance** page problems in the Claude Console take two forms for an organization on the Claude API: a page-not-found error, or a page with no **Compliance API** section. Verify that you hold the admin role, then verify that your organization has no parent organization. When both are true, the organization might not be eligible for self-service enablement, which is offered to Claude Enterprise organizations and eligible standalone Claude Console organizations. Contact your account team or Anthropic support in that case.